A small shell check at a commercial print shop prints "FAILED" whenever it finds anything except `200`. Today it failed on a `202`, right after a member asked Claude about the press queue.

The check is too strict. The press-queue MCP server is reached through an MCP tunnel in Claude Enterprise on Docker Compose, and the log of `mcp-proxy`, the tunnel stack's proxy, records the server's response in the `status` field of each `request completed` line. Both `200` and `202` mean that the tunnel works.

Timing is the condition to enforce: the line must be from the time of the test request. The script should read the log within 2 minutes of the tool call, pick the line whose `request_host` is the connector's hostname, and accept either status.

```bash
docker compose logs --since 2m mcp-proxy | grep "request completed"
```